The launch checklist for a dog-boarding marketplace has one open line: can Claude users register without inventing another password, and is that safe to promise for the busy season? Signing in with Claude covers the first half, since new users can sign up while they add the marketplace's connector in Claude.

The second half needs care. Signing in with Claude is a Beta Service, meaning prerelease software. It is provided under the company's agreement with Anthropic, such as the Commercial Terms of Service, together with the Service Specific Terms. Endpoints, parameters, and behavior can change while the beta lasts, and it might not be suitable for production use. The team therefore reads both sets of terms before committing, and it reserves engineering time in case a detail such as the `idp_hint=claude` parameter changes.